**Q: I put a connector's URL on our MCP denylist, and it still turned up in a Claude Code cloud session. I assumed the denylist worked everywhere. What went wrong?**

Matching by URL isn't reliable in cloud sessions. The cloud host passes claude.ai connectors in, and it can do so under a different URL from the one you listed, so an allowlist or denylist entry for the connector's address may not match.

To block connectors in cloud sessions, turn the approach around: set an allowlist limited to managed settings, and put only your own servers on it, identified by `serverUrl` or `serverCommand`. Server-managed settings are one place to define that allowlist.